A request to Claude's Messages API can list several custom strings in `stop_sequences`, and the caller may need to learn which one ended the output. Two response fields answer this. The `stop_reason` field reads `"stop_sequence"`, showing that the model generated one of those sequences. The `stop_sequence` field, typed as string or null, then holds a non-null string with the sequence that was generated.